**Anthropic's check on our EFS bucket failed. What now?**

*We saved data controls for our Google Cloud project, where we serve Claude models to customers. One bucket never went active.*

Fix whatever the response names, then save the settings again with the data controls update. For Enterprise Frontier Safeguards (EFS, in beta, or Preview on Google Cloud), Anthropic checks every bucket and key after you save them, and that usually takes about half an hour. To follow progress in the Python SDK, retrieve the settings using the number of the project that calls Claude:

```python
import anthropic

project_number = "123456789012"

client = anthropic.Anthropic()

controls = client.beta.organization.providers.google.projects.data_controls.retrieve(
    project_number
)

print(controls)
```

Keep retrieving until each bucket and each key has the status `active`. A 401 along the way calls for exporting a fresh admin token.